**Editing a plugin list sounds like a harmless settings tweak. Why is our security lead so nervous about the Claude Tag write scope?**

That edit decides what code runs. A Claude Tag Bundle gives Claude tools in the Slack channels and workspaces it's attached to, and it can load plugins into Claude's sessions. Plugins bring components such as skills, hooks and MCP servers. Once a plugin is added, its hooks and MCP servers run in the sessions that use that Bundle.

An Enterprise Admin API key needs only the `write:claude_tag` scope to add a plugin, so whoever holds one can add code to Claude's sessions in Slack. Your security lead is right to treat it as a sensitive credential and restrict who has it. This applies to the Claude Tag API, which is in beta for Claude Enterprise organizations only.